# Review comments on a manual test plan for the MCP Inspector

The plan under review uses the composable test servers from the MCP Inspector repository. "Modern" refers to MCP as of the 2026-07-28 revision and "legacy" to the protocol before it.

```text
1. Start events-legacy-http.json on the legacy era; open the Events tab.
2. Check events in the web client only.
3. Start subscriptions-never-acknowledged-http.json on the modern era;
   subscribe to one resource; expect "Not acknowledged".
4. Wait for the Inspector to retry the subscription.
```

**Step 1.** That tab will not appear. The Events extension (`io.modelcontextprotocol/events`, SEP-3415) is limited to the modern era, so switch to `test-servers/configs/events-modern-http.json` on a modern connection. Keep `test-servers/configs/events-legacy-http.json` as a negative test. It is a legacy server that advertises Events against the rules, and `legacyRequests: 0` from its `get_event_stats` tool shows that the Inspector sent it no events requests.

**Step 2.** Coverage is too narrow. When a modern server advertises the extension, the web client's **Events** tab lists event types and subscribes by poll, push or webhook, so test all three modes. The TUI also has an Events pane, and both the CLI and mcpdo expose the `events/*` methods.

**Step 3.** One subscription is not enough. The server from `test-servers/configs/subscriptions-never-acknowledged-http.json` acknowledges the first subscription and refuses each listen that follows. Add a subscription to a second resource before checking the stream-status badge in the Subscriptions header.

**Step 4.** Please remove this step. `Not acknowledged` appears when the server returns a plain result for `subscriptions/listen` and never sends `notifications/subscriptions/acknowledged`, and the Inspector does not try again in that situation.